**A few plugins from our GitHub repo never showed up in Claude after syncing. I'm new to this admin role. How do I find out what went wrong?**

Check the marketplace's own page. In your Claude Team or Enterprise organization, a repository you sync plugins from is called a marketplace. Go to **Organization settings**, open the **Marketplaces** tab or page, and select the one that points to your repository.

When a sync fails, that page tells you the date of the failure and the reason for it. If the sync skipped any plugins, a **View affected items** link appears as well. Once you've fixed the cause, select **Re-sync** (or **Check for updates**) to try again, since marketplaces don't sync on a schedule.